Two conditions govern access to the beta plugin that puts a seller's Salesforce accounts, opportunities, and pipeline in Claude. The organization needs a paid Claude plan, and any paid plan qualifies. It also needs approval from Salesforce, which is given through Salesforce's beta sign-up. Anthropic stated these terms on September 15, 2026, in its changelog entry for Salesforce in Claude.